**Questions about boundaries in the Microsoft 365 connector for Claude**

*How are organizations kept separate when they share one connector?*
The Microsoft 365 connector uses a common-scoped multi-tenant configuration. A tenant is an organization's Microsoft Entra directory, and tenants are cryptographically separated from one another. Digitally signed access tokens tie every user to their own organization's tenant.

*How does an admin stop a member from connecting a work Microsoft 365 account to a Claude account outside the organization?*
By turning on "Restrict verified-domain connectors to your enterprise."

*Whom does sensitivity label blocking cover?*
The feature exists on Claude Enterprise plans, where an Owner or Primary Owner connects a Microsoft Entra tenant and picks the Microsoft Purview sensitivity labels to block. From then on, the connector checks SharePoint and OneDrive files, email, and email attachments before passing content to Claude. Coverage follows the tenant: everyone connecting with a work or school account from it is included. Someone who connects from another tenant, or with a personal account, is not.

*Can Claude search a mailbox that isn't the user's own?*
It can search a shared mailbox when the user has been granted delegate access to it in Microsoft 365. Full access and folder-level delegation both qualify. That access is read-only and comes through the Mail.Read.Shared permission.

*Is all of the user's own email searchable?*
No. Email search doesn't extend to a user's separate Online Archive mailbox, also called the In-Place Archive.